**Show your name** is a toggle on Max, Ultra and Pro plans that controls whether the sharer's display name appears on a shared Claude Code session. The name is shown unless the toggle is turned off. To reach it, go to **Settings > Privacy** on claude.ai and click **Manage** next to **Shared Code sessions**. The **Require repository access to view your shared sessions** toggle is in the same place.